**Claude gave me a tool call in the Messages API response. How do I send the answer back so it lines up with the right call?**

Use the call's ID. Suppose you defined a client tool named `get_stock_price` and asked "What's the S&P 500 at today?" The Claude Messages API response might contain this block:

```json
{
  "type": "tool_use",
  "id": "toolu_01D7FLrfh4GYq7yT1ULFeyMV",
  "name": "get_stock_price",
  "input": { "ticker": "^GSPC" }
}
```

Run your function with `{"ticker": "^GSPC"}`, then put the output in a `tool_result` block inside a subsequent `user` message:

```json
{
  "type": "tool_result",
  "tool_use_id": "toolu_01D7FLrfh4GYq7yT1ULFeyMV",
  "content": "259.75 USD"
}
```

The value of `tool_use_id` repeats the `id` from the `tool_use` block, which ties the result to that call. The result travels under the `user` role, not the `assistant` role.